# Early feedback on an unfinished MCP proposal

Authors of an incomplete Model Context Protocol (MCP) proposal can get feedback on where it is heading, what it depends on and which major concerns it raises. The request comes from a working group lead or Core Maintainer. Feedback is the only outcome: the proposal leaves the discussion without approval, and no slot in an upcoming release is held for it. MCP calls this step a pre-review, as distinct from formal review.